To learn which services call Claude Opus 5.6, an operations engineer at an online tutoring marketplace searches the monorepo for `claude-opus-5-6`. Only the PHP checkout code matches, although she knows the Ruby scheduler and the Rust matching engine use that model too.

The search misses them because the same model can be written differently in each Claude SDK. The PHP code passes the model ID as a string, while the Ruby and Rust services use SDK identifiers.

PHP, as a named argument to `$client->messages->create()`:

```php
model: 'claude-opus-5-6',
```

Ruby, inside `client.messages.create`:

```ruby
model: Anthropic::Model::CLAUDE_OPUS_5_6,
```

Rust, on `MessageCreateParams::builder()`, with `Model` imported from `anthropic::types::messages`:

```rust
.model(Model::ClaudeOpus5_6)
```

All three select `claude-opus-5-6`. Her search should cover `claude-opus-5-6`, `CLAUDE_OPUS_5_6` and `ClaudeOpus5_6`.